Every Monday, a construction firm's operations coordinator spends an hour scrolling her project's Slack channel and typing up who is waiting on whom. On top of that, she keeps a sticky note of contracts she has to pester people about.

Claude Tag fits this job. It is built to track a project from a Slack channel: it pulls status, posts project digests that no one has to compile, and follows up on contracts, design reviews, and pull requests until they close. The team gets the picture without having to ask for it.

She starts by posting a message to `@Claude` in the project channel. A status question returns one digest, a scheduled request posts digests on a recurring basis, and a follow-up request keeps chasing an approval until it lands.